# Decision guide: choosing how much Claude Tag says on its own

Claude Tag does not wait for an @-mention everywhere. It replies untagged in one-to-one DMs, in threads it is already part of, and to those channel and group DM messages that it judges warrant a reply. Three controls adjust how much it volunteers, and the right one depends on the problem.

**Claude keeps responding in one thread.** Once Claude has joined a thread, every reply there reaches it with no further mention. Quiet that single thread to end this.

**Claude speaks up too often across a channel.** Turn unprompted replies off for the whole channel. The channel's **How Claude participates** setting has an **Only when @-mentioned** option, under which Claude waits for a person to mention it, though it can still reply untagged in a thread it is already part of.

**Claude stays silent on messages you want answered.** Tell it, in the channel, which kinds of untagged messages to answer, and ask it to remember.

**You need an answer to one particular channel message.** Include `@Claude`. In a channel the mention guarantees a reply, even though Claude can reply without one.

**Claude has gradually gone quieter.** The cause may be the channel's own habits. Claude records in channel memory whether people act on its unprompted replies or ignore them, and a channel that ignores them hears from it less.

**The posts arrive on a schedule.** Work that Claude does on a schedule, and not in reply to a message, is a routine. Routines have their own separate controls, so look there instead.